**Is Claude Opus 5.6 broken? Our staging job uses thinking, and it gets a 400 back from the Claude API, while the identical payload worked on our older model.**

The model is behaving as designed if the payload sets `thinking.type` to `"enabled"`. That value asks for extended thinking, the fixed-budget mode, and Claude Opus 5.6 rejects it with a 400 error. So does every other Claude 4.7 or later model.

Switch the request to adaptive thinking. Drop `budget_tokens`, change the type to `"adaptive"`, and control depth through effort. In the Python SDK, the arguments to `client.messages.create` become:

```python
thinking={"type": "adaptive"},
output_config={"effort": "high"},
```

Treat `"high"` as an example, and pick the level from your own evaluations. Going back to `"enabled"` isn't an option on Claude 4.7 and later models.